An interior-design app uses the Claude API to suggest paint palettes, and its developer plans to keep any prompt edit that nudges the test score upward. His script runs each case exactly once and prints one percentage.

That percentage is a point estimate with no error bar. One rep, meaning one trial of each case, cannot show how far the score moves between runs when nothing has changed, so a small rise could be ordinary variation.

Two changes fix the eval. The runner, the code that executes the cases, must support reps so that each case can be tried several times. Every reported number must then carry an interval instead of standing alone. With intervals in place, the rule for reading results is direct: a difference between two variants that is smaller than the run-to-run spread is not meaningful, and it gives no grounds for keeping the edit.